Base pricing for the latest Claude models is stated per million tokens (MTok), with separate input and output rates:

- Claude Fable 5.2: $8 input, $40 output
- Claude Opus 5.6: $4 input, $20 output
- Claude Sonnet 5.6: $2 input, $10 output
- Claude Haiku 5.5: from $0.10 input, from $0.50 output

Requests sent through the Batch API are 50% off.